A vendor host has to appear in two places for a Claude Managed Agents vault credential to reach it: the `allowed_hosts` list on the credential and the `allowed_hosts` list on the environment. Anthropic's road trip planner quickstart, which calls the National Park Service and Windy APIs with vault-held keys, documents what happens on a mismatch. When the credential permits a host that the environment's networking leaves out, the session emits a `session.error` of type `credential_host_unreachable_error`.